# Onboarding note: where our TypeScript code sets Managed Agents beta headers

Welcome to the team. You will notice that our Claude Managed Agents code almost never mentions a beta header, although the product is in beta. Here is why, and where the single exception lives.

A beta header tells the Claude API to enable a beta feature. For nearly all of Managed Agents the value is `managed-agents-2026-04-01`. It covers the basics we touch daily: Agents, Environments, Sessions, Events, Session Resources and Session Threads. It also covers Outcomes, Multiagent, Vaults, Credentials and Deployments, so adopting any of those later introduces no new header. Memory Stores stands apart with `agent-memory-2026-07-22`, which the SDK sets on `client.beta.memory_stores.*` calls.

The Anthropic SDK handles the main value for us as well. Calls on `client.beta.agents`, `client.beta.environments`, `client.beta.sessions`, `client.beta.vaults`, `client.beta.deployments` and `client.beta.deployment_runs` carry `managed-agents-2026-04-01` with no work on our side.

`client.beta.files` is missing from that list, and that matters in one place. When we collect the files that belong to a session, we filter the listing by `scope_id`. That filter requires the Managed Agents header, and the files namespace does not add it, so we pass it ourselves:

```typescript
const files = await client.beta.files.list({
  scope_id: session.id,
  betas: ["managed-agents-2026-04-01"],
});
```

Please keep the `betas` line when you edit this call. Please also leave it local to this call, because a memory store request that carries both Managed Agents headers returns a 400.